During code review for a museum audio-guide builder, someone flags a string beginning with `clid_` that appears in a browser redirect. The reviewer assumes a secret has leaked and asks for it to be hidden.

The string is the client ID of the product's OAuth app for Linked billing, the beta Claude API feature that lets customers pay for Claude usage through their own Claude organization. A client ID is public. It starts with `clid_`, and developers copy it from **Client ID** at the top of the app's page in the Claude Console.

Its presence in the redirect is expected. Every request to `auth.claude.com`, Anthropic's authorization server, carries the client ID, and that includes the redirect that takes a customer to the approval page.